**Breaks in what a provider needs to install and run**

A dependency bump can break users of a Terraform provider when it changes behaviour on the wire. So can a change to the set of platforms in the release build, to the registry address, or to the minimum Terraform version or plugin protocol (`terraform-registry-manifest.json`). In the anthropics/terraform-provider-anthropic repository, REVIEW.md gathers these under the heading "Requirements rise" and treats them as breaking changes for the Anthropic Terraform provider.